With `offline_access`, `auth.claude.com` returns a second token for a connection. A connection, in Claude Platform OAuth (beta), is the `ocon_`-prefixed record of a link to your app, and `auth.claude.com` returns an access token for it. The refresh token is the addition that `offline_access` brings. Together, the access token and the refresh token are called the connection's OAuth tokens. Parameters and behavior can change while the service is in beta.